**First time doing this. I've exported all the Microsoft Foundry variables. Is there a special command or flag to launch Claude Code against Azure?**

Use the ordinary command. From your project directory, with the environment variables set, run:

```bash
claude
```

Claude Code reads `CLAUDE_CODE_USE_FOUNDRY` and the other Microsoft Foundry variables from the environment. For example, `CLAUDE_CODE_USE_FOUNDRY=1` enables the integration and `ANTHROPIC_FOUNDRY_RESOURCE` holds your Azure resource name.

The connection to your Azure resource is made on the first prompt you send. If that prompt fails with repeated connection errors, check that `ANTHROPIC_FOUNDRY_RESOURCE` contains your real resource name and not a placeholder, since Claude Code builds the endpoint URL from that value.